An administrator who set `OTEL_EXPORTER_OTLP_CERTIFICATE` to trust a private CA will find it has no effect on Claude Code sessions that send OpenTelemetry data to the collector configured in the Enterprise Admin Console. For that collector, Claude Code disregards every gRPC certificate variable, no matter which protocol was picked in the console. Client certificates for mutual TLS come instead from `CLAUDE_CODE_CLIENT_CERT` and `CLAUDE_CODE_CLIENT_KEY`, plus `CLAUDE_CODE_CLIENT_KEY_PASSPHRASE` optionally. The variable that makes the session trust the private CA is `NODE_EXTRA_CA_CERTS`.